Should approval be an empty response, the word `OK`, or a boolean? A developer at a chain of climbing gyms has tried to guess while stubbing out the service that will vet staff requests to Claude.

With Inference hooks, which only Claude Enterprise organizations can use, that service is called an AI security server, and its answer is called a verdict. To allow a request, it replies with HTTP status 200, sets `Content-Type: application/json`, and sends this body:

```json
{"action": "allow"}
```

Returning this for every call gives her the smallest working integration, enough for a first round trip with Anthropic. The stub has one gap. It says yes to any caller, including one whose request carries no signature at all. She needs to add signature verification before the organization starts to enforce verdicts.